SemVer 2.0.0, short for Semantic Versioning, is followed generally but not strictly by the `Anthropic` C# package for the Claude API. Two kinds of backward-incompatible change may be released as a minor version instead of a major one:

1. A change to library internals that are technically public yet neither intended nor documented for external use.
2. A change that, in practice, is not expected to impact the vast majority of users.

A minor version of the Anthropic C# SDK can therefore include either kind of change.